A bookkeeper serving several restaurants has no live link to any accounting system, only exported files, and she asks whether Claude's finance tools are any use to her. Her brother, who works in a larger finance team, wants the data to arrive by itself.

Anthropic's Finance & Accounting plugin serves both, though it works best when connected to financial data sources through MCP (Model Context Protocol) servers. Those servers are added to the `mcpServers` section of `.mcp.json` in the plugin directory. Connecting the ERP and data warehouse servers lets the plugin pull financial data automatically, which is the setup her brother needs. Without those connections, users can paste data or upload files for analysis, so the bookkeeper can work from her exports.